**I've got an in-house helper that only accepts an `HttpResponseMessage`. Any chance of getting that actual object out of a Claude call made with Anthropic's C# SDK?**

Yes. Make the call through `WithRawResponse`, the prefix that gives you the HTTP-level response in place of a deserialized C# class, and then read the `RawMessage` property:

```csharp
var response = await client.WithRawResponse.Messages.Create(parameters);
var httpMessage = response.RawMessage;
```

`RawMessage` holds the underlying `HttpResponseMessage`, which you can pass to your helper. In this snippet, `client` is an `AnthropicClient` and `parameters` is a `MessageCreateParams`. For cases where only the status or the headers matter, the same `response` object also offers `StatusCode` and `Headers` directly.